**Q: Weird one: every Google Cloud variable is exported correctly, yet I suspect my `ant` commands are landing on the regular Claude API. Could the tool itself be at fault?**

It could, so check which build you have. Releases of the `ant` CLI older than 1.39.0 ignore the settings for Claude Models on Google Cloud (Anthropic managed), the Anthropic-operated Claude API reached through a Google Cloud project. Such a build may send your requests to the Claude API instead, however correct the variables are.

Upgrade to the latest `ant`, which for this platform means 1.43.0 or later. The `ant apply` command has a version requirement of its own, so confirm that one separately if you use it. After upgrading, run `ant auth status` and make sure `Google Cloud` is the active credential.